After a security alert, a dental-supply wholesaler wants to know whether anyone slipped an extra credential onto the private link between Claude and its order server. The administrator sees a list of certificates but can't tell which ones belong there.

Claude Enterprise's compromise response for MCP tunnels includes a tunnel check for this purpose. It looks for certificates and tokens that nobody can account for, and it divides the work between two people. The engineer who runs the tunnel stack writes down the certificate authorities (CAs) that should be on the tunnel, identified by fingerprint, and hands over that list. An Owner (Owner or Primary Owner) compares it with **Certificates** on the tunnel's page and also checks each token. The engineer supplies what is expected, and the Owner supplies what is actually there.